**I'm happy with whatever models Claude Code picks by default on Bedrock. I only want `global.` IDs where it now uses `us.` ones. Do I have to pin every model to get that?**

Pinning isn't needed. Set `ANTHROPIC_BEDROCK_REGION_PREFIX` instead, which keeps Claude Code's built-in default models on Amazon Bedrock and changes only their preferred prefix:

```bash
export ANTHROPIC_BEDROCK_REGION_PREFIX=global
```

With that value, the `opus` alias resolves to `global.anthropic.claude-opus-5-6`, the built-in default carrying your prefix.

Compare that with a pin. Setting `ANTHROPIC_DEFAULT_OPUS_MODEL='us.anthropic.claude-opus-4-8'` makes `opus` resolve to `us.anthropic.claude-opus-4-8`, exactly the ID you wrote. The prefix variable leaves the choice of version with Claude Code, while a pin fixes both the version and the prefix.